**Q: I assumed reading an MCP resource would just give me back a string of text. My code breaks on that. What am I missing?**

The result is an object, not a plain string. In the Claude TypeScript Agent SDK, the tool named `ReadMcpResourceTool` returns the contents of the requested MCP (Model Context Protocol) resource in this shape:

```typescript
type ReadMcpResourceOutput = {
  contents: Array<{
    uri: string;
    mimeType?: string;
    text?: string;
    blobSavedTo?: string;
  }>;
  error?: string;
};
```

The `contents` field is an array, so loop over it. Only `uri` is guaranteed on each item. `mimeType`, `text` and `blobSavedTo` are all optional, which means an item may arrive with no `text` at all. Alongside `contents`, the output can carry an optional `error` string that your code should handle.